**Benchling is connected to Claude and I want to compare two preclinical studies. How should I word my first message?**

Open with two things: which studies you need compared, and what you want to understand about them. A prompt of this shape works:

```
Summarize the study designs for ST042 and ST043 and how they're different, including a table indicating key differences. Link all my notebook entries and sources.
```

ST042 and ST043 are example study names, so substitute your own. The prompt names the studies, states the focus (study design and differences), asks for a table, and requests links. That last sentence prompts Claude to query Benchling's database for actual entry IDs and return them as clickable links.